After a credential swap across a hotel group's internal tools, two jobs break in different ways. One logs 401, the other logs 404, and the developer wonders whether both share a cause.

Both jobs call the Claude Compliance API, which separates authentication failures by status. A Compliance Access Key (`sk-ant-api01-...`) or Console Admin API key (`sk-ant-admin01-...`) that fails to authenticate gets 401 Unauthorized on every endpoint. That key is unrecognized, deactivated or expired, so re-enable or replace it. A request with no key, or with a key of the wrong type, generally gets 404 with the bare message `Not found`; check the `x-api-key` header and the key's prefix.

The split does not hold on two endpoints, which return 401 `authentication_error` for a missing or wrong-type key as well:

```text
GET /v1/compliance/organizations/{organization_id}/settings
GET /v1/compliance/organizations/{organization_id}/security_posture
```